**Q: Is there an API call that shows how much each chat project in our organization gets used?**

Yes. The Claude API has an analytics endpoint named Get Chat Project Usage, at `GET /v1/organizations/analytics/apps/chat/projects`. For the day you ask about, it reports activity metrics for every chat project in the organization, ordered by project ID. Long results come back in pages that you walk through with a cursor. Your organization must be on a Claude Enterprise plan, and the API key needs the `read:analytics` scope.

```bash
curl https://api.anthropic.com/v1/organizations/analytics/apps/chat/projects \
    -H 'anthropic-version: 2026-10-21' \
    -H "Authorization: Bearer $ANTHROPIC_API_KEY"
```